A data engineering team relies on a Claude Code skill that validates shell commands before they run. Their administrator confirmed that company policy now switches off the skill's automatic validation, and the team lead has been pasting reminders into prompts as a stopgap.

The policy is the `strictPluginOnlyCustomization` managed setting, which locks hooks to plugins and managed settings. Hooks are handlers that Claude Code runs automatically at set points, and this skill declares its hooks in frontmatter. Plugin skills keep their frontmatter hooks under the lock, so the fix is to repackage the skill:

1. Move the skill into a plugin.
2. List the plugin in a marketplace.
3. Install the plugin from that marketplace.

Claude Code may refuse the marketplace with the message `is blocked by enterprise policy`. If that happens, the team lead has to ask the administrator to allow that marketplace.